A tutoring startup wants every agent run to write into its own S3 folder, but the developer does not know the run's identifier until creation finishes, so he generates random folder names and tracks them in a table. Claude Managed Agents on Amazon Bedrock removes that step with the template variable `{session_id}` in an S3 resource's `s3_uri`. He sends those characters exactly as written in the beta Create Session request (`POST /anthropic/v1/sessions`), and the service replaces them with the session's ID when the session is created.

In an `s3_mount` URI (a mounted folder), a folder name can be the variable. In an `s3_object` URI (a copied file), any name after the bucket can be exactly `{session_id}` with no other text in that name, which rules out `run-{session_id}`.

```json
{
  "type": "s3_mount",
  "mount_as": "read_write",
  "mount_path": "/mnt/output",
  "region": "us-east-1",
  "s3_uri": "s3://tutoring-runs/lessons/{session_id}/"
}
```